**Q: If our source code is free of vulnerabilities, the build system doesn't need much attention, does it?**

It does. Anthropic's article "Preparing your security program for AI-accelerated offense" recommends securing the build pipeline because an attacker who can inject code between commit and deployment does not need to find a vulnerability. Clean source code therefore leaves that route open. The article points to the SLSA security framework, which provides a graded path. Its lower levels establish which commit produced which artifact, and its higher levels make the build itself verifiable.